**Q: The model defaults in riv2025-long-horizon-coding-agent-demo disagree between files. I'm guessing the Makefile's value is the one to standardize on?**

That is what LEARNINGS.md recommends. In Anthropic's archived riv2025-long-horizon-coding-agent-demo repository, it calls for a single source of truth, with the `Makefile` `DEFAULT_MODEL` as canonical; that value was `us.anthropic.claude-opus-4-6-v1`, which the `bedrock_entrypoint.py` fallback already matched.

The two files that differed were `src/config.py`, with a `claude-sonnet-4-5` ID, and `docker-compose.yml`, with a `claude-opus-4-5` ID. LEARNINGS.md says to update both to match the Makefile, or to have `src/config.py` read the value from the environment at runtime:

```python
os.environ.get("DEFAULT_MODEL")
```